A warehouse inventory tool in Java will have Claude return stock reports as typed objects. The developer wants to find out that a class makes a bad schema before spending an API call, and is weighing a homemade checker.

The Claude Java SDK includes that check. Structured outputs, the feature that shapes Claude's reply as JSON matching a schema, support a subset of the JSON Schema language. The SDK generates schemas automatically from your classes to align with that subset. Calling `outputConfig(Class<T>)` on the `MessageCreateParams` builder also validates the schema derived from the class you pass.

Two layers of checking apply:

- **Local validation** is done by the SDK, with no request sent.
- **Remote validation** is done by the Claude API on the JSON schema when the request arrives.

A schema that passes locally is still validated by the API.